The `egress.allowed_hostnames` list is one of two limits that take effect when you turn on `cma-egress`, the egress gateway proxy for self-hosted Claude Managed Agents. The gateway connects to the hosts in this server setting and to no others. The second limit is that the gateway becomes the sandboxes' only path to the internet. Write each entry as an exact public hostname, such as `api.github.com`, because wildcards aren't allowed. Any host that your agents' commands download from needs an entry.